Lena, a sales manager, is already logged in to her CRM and three partner portals in Microsoft Edge. She would like Claude to pull figures from those open tabs without her signing in to everything again somewhere else.

Claude in Chrome fits this. It is Anthropic's browser extension, and despite its name it works in the user's own Google Chrome or Microsoft Edge, with the tabs and sign-ins already there. Her company uses Claude Desktop on third-party (3P). With Claude in Chrome on, Claude can open tabs in her browser and work in them during tasks and Code sessions.

Her admin asks whether this changes where model requests go. It doesn't: they still go to the organization's inference provider. On 3P, the extension is available only to organizations managed from the Enterprise Admin Console.